**Reporting an in-progress tool call to Claude from Rust**

A Rust program that starts a long build for Claude can say so immediately and supply the build's outcome in a later message. Async tools on the Messages API make this possible, and the immediate reply to the tool call is:

```rust
call.result("...").status(ToolResultBlockParamStatus::Running)
```

Claude needs a declared tool for waiting on that outcome. Allowing at most 600 seconds for each wait, the Rust SDK adds it with `.add_tool(WaitTool20261101::new().max_wait_seconds(600))`. A client that retries 10 times is built with `anthropic::ClientBuilder::from_env().max_retries(10).build()?`.